# Option previews for clarifying questions in the TypeScript Claude Agent SDK

An agent built on the Claude Agent SDK asks its user for direction through the `AskUserQuestion` tool. The call arrives at the application's `canUseTool` callback as a set of multiple-choice questions, and every option carries a `label` and a `description`. For some decisions, such as picking a card layout, words alone make the choices hard to compare, so the TypeScript SDK can attach a visual mockup to an option.

The query option that controls this is `toolConfig.askUserQuestion.previewFormat`. It has three states:

| Setting | What `preview` holds |
| - | - |
| unset (default) | Nothing. No previews are generated and the field is absent. |
| `"markdown"` | ASCII art and fenced code blocks |
| `"html"` | A styled `<div>` fragment |

An HTML preview opens with markup such as `<div style="padding:12px;border:1px solid #ddd;border-radius:8px">`. Three constructs never reach the application: `<script>`, `<style>`, and `<!DOCTYPE>` are rejected by the SDK before `canUseTool` runs.

Two properties of the setting shape how an interface uses it. First, its scope is the session. Whichever format is chosen governs every question asked in that session. Second, turning it on does not put a preview on every option. Claude adds `preview` where seeing the alternatives aids the decision, as with layouts and color schemes, and leaves it off where a picture adds nothing, as with yes/no confirmations and text-only choices. Rendering code therefore has to test `preview` for `undefined` before it draws anything.